A user profile ID, attached to every Claude API request made for one end customer, narrows how far a safety enforcement action reaches. With the ID present, Anthropic can distinguish that customer's traffic from your organization's own usage and from the traffic of your other end customers. A restriction or a ban can then apply to that single user profile instead of to the whole organization. The user profile is the Claude Platform record you create for each end customer.